**The status glyph in Claude Code's tab title**

The status glyph is the symbol Claude Code puts in front of the terminal tab title. It is left out in one case: a terminal that reports support for the OSC 7501 Program Status Protocol. Such a terminal shows the session's state itself, meaning whether the interactive Claude Code session is working, waiting on you, or done. There the tab title doesn't start with the glyph, while in other terminals Claude Code places it ahead of the title.